The founders of a small drug startup are still arguing about how their next study should be designed. A full protocol would be premature, yet they want to see the background research and hear a proposed approach.

Claude's Clinical Trial Protocol skill has a mode for teams that haven't chosen a design, called Research Only mode. The chief medical officer asks Claude to use the skill in Research Only mode, and Claude can then summarize its research and suggest a study design without producing a protocol draft.

Starting this way leaves the full draft available, since the team can continue to a complete protocol afterward. The skill is a sample that needs code execution and web search, and its README section should be reviewed before use.